Nobody is watching when a timed agent run fails to open a session, so self-hosted Claude Managed Agents provides ways to notice. The server's log marks skipped runs with the text `skipped a deployment's scheduled runs`. For an alert, first get the server's metrics into Prometheus, then open `monitoring/prometheus-alerts.yaml` from the release archive and load the rule named `CMAScheduledRunsMissed`. When it fires, find the scheduled deployment in question by looking for `deployment_id` in the log.